**Q: I keep seeing "earned channels" in campaign briefs and I'm honestly not sure what counts. What does the campaign-plan skill in Anthropic's marketing plugin include there?**

The skill's Channel Selection Guide sorts channels into owned, earned and paid, and it lists five as earned. PR/media is best for awareness, credibility and launches, at high effort. Guest content serves audience expansion, SEO (search engine optimization) and credibility, at medium effort. Influencer/partner work serves audience expansion and trust, at medium-high effort. Community is for awareness, trust and feedback, at medium effort. Reviews/ratings help with credibility, SEO and consideration, and carry the lightest rating of the five, low-medium.